After pasting the same server config and message loop into a fourth notebook cell, site reliability engineer Kwame wants a single call for checking builds. The Claude Cookbook's observability agent notebook (September 12, 2025) comes with one. Its module `observability_agent/agent.py` wraps the observability pattern, a Python Claude Agent SDK agent connected to the GitHub MCP (Model Context Protocol) server, in a reusable async function named `send_query`:

```python
from observability_agent.agent import send_query

result = await send_query(
    "Check the CI status for the last 2 runs in anthropics/claude-agent-sdk-python. Just do 3 tool calls, be efficient."
)
```

Kwame must `await` the call, and he imports it from the Cookbook's `observability_agent.agent` module, not from `claude_agent_sdk`. The function handles activity display, context reset and result visualization internally. In the notebook's recorded run, that query produced one `mcp__github__list_commits` call and two `mcp__github__get_commit` calls.